**How a mod describes a colored grid to the terminal**

Three numbers describe each position in a colored grid that a Claude Code mod draws in the terminal: a code point for the character, then its color, then its background color. All of those triples are packed into a single base64 string, and characters that aren't exactly one cell wide are not allowed. That string goes in the `cells` prop of a `Raster` element, next to `columns` and `rows` for the dimensions and a `key`.

```javascript
// One cell before packing: code point, color, background
['█'.codePointAt(0), 0x2e7d32, 0x01000000]
```